The browser and computer use SDK toolsets are classes in Anthropic's Python and TypeScript SDKs that connect Claude to a web browser or a desktop through a driver that the developer supplies. They are in beta, and only select models support them. Each platform that offers the toolsets exposes them through the Messages API. That holds for the Claude API, Amazon Bedrock, Claude Platform on AWS, Claude Models on Google Cloud (Anthropic managed and Google managed), and Microsoft Foundry (hosted on Anthropic or on Azure).